**Does an MCP server need a plugin in Claude Tag?**

Whether a plugin is required depends on the credential that the custom MCP server needs. A server that demands something other than a sign-in or a key sent in a fixed request header, such as **OAuth 2.0 client credentials**, is the case for a plugin. When a sign-in or fixed headers are enough, a Claude Tag admin can skip the plugin and set the custom connector's credential type to **MCP Connector**.